An administrator trying to fetch token counts keeps getting a 403 about a missing permission. He has created three new keys, and the error hasn't changed.

With the Claude for Government Analytics API (beta), the scope named in the `missing_scope` error tells him the fix. If it names `read:analytics`, he needs a key from the organization's **Admin API keys** page that was created with **Usage and cost reports** selected.

His error names `read:compliance_activities`. That error, like `no such Compliance API endpoint`, comes with a 403 or 404 and means the request went to the Compliance API's address, so a new key won't help. He sends it to `/gateway-api/v1/organizations/analytics/usage` on his Claude for Government host instead. The full address is under **Calling the Analytics API** in **Settings > Admin API keys**.